Which credential should a car-wash chain's nightly job use when Claude checks soap levels in a private inventory service? The developer has only the token that provisioned the connection, scoped `workspace:manage_tunnels`.

That scope gives no access to the Messages API. The service sits behind an MCP tunnel on Claude Platform (research preview), which connects a workspace to private Model Context Protocol (MCP) servers, and the Messages API request must be made in the workspace where the tunnel was created. Four credentials are accepted:

- A CLI sign-in token for that workspace.
- A Workload Identity Federation token for that workspace carrying `workspace:inference` or `workspace:developer`.
- A Developer API key whose scope is that workspace.
- A Developer API key scoped to the organization, sent with the `anthropic-workspace-id` header naming that workspace.

A federation token with `workspace:inference` would serve the nightly job.